# Annotated event trace: a result that arrives before its call

This illustrative trace comes from a Claude Managed Agents session with async tools enabled. A subagent (an agent on its own thread) runs a script that calls a custom tool, `provision_server`, which the client answers.

1. **The subagent ends its script.** Whenever the server ends a script, it closes that script's open calls. The same happens at a `user.interrupt`, which ends all scripts on the threads it reaches. There is one more trigger: removing a tool from the primary thread's agent closes a waiting call to it, though that script continues.
2. **A `user.custom_tool_result` appears on the primary thread's stream.** The client never sent it. It is a copy of the error result that the server writes for a closed call, and for a subagent's call such a copy usually reaches the primary stream.
3. **The `agent.custom_tool_use` event shows up afterwards.** The copy can come ahead of the call's own event. The client must not start a call that already has a result, or one whose thread has terminated (`session.thread_status_terminated` reports that).
4. **Suppose the order had been reversed.** The client would already be provisioning. The server ignores a late answer, but the close doesn't halt the client's code, so that code should look for a result before each step that can't be undone. On a self-hosted worker a closed call can still run, so the close is no safeguard there.
5. **The stream drops and the client reconnects.** A second call has been waiting on the client while the session was `running`, so the latest idle might not list it. The client reads the event history, notes the results first, and then handles the calls. A set of handled event IDs keeps any call from starting twice.